**Agent view shows a failed row, terminal host process died. Do I have to start a new Claude Code session and explain the task all over again?**

No. Select the failed row in agent view and press `Enter`. Claude Code restarts the background session on a fresh host process, which is the process its terminal runs in under the background service. The conversation was saved when the old host died, so it resumes after the restart.

One exception applies: a row that runs a shell command can't be restarted this way. For that kind of row, dispatch the command again to rerun it.